**Q: Staging and production use different workspaces on Claude Platform on AWS. I'd love to stop editing PHP every time we deploy. Can the workspace ID live outside the code?**

Yes. Set the environment variable `ANTHROPIC_AWS_WORKSPACE_ID` in each environment. The Anthropic PHP SDK accepts it as the alternative to passing the ID in code, which looks like this:

```php
$client = new Anthropic\Aws\Client(workspaceId: $workspaceId);
```

Two conditions come with this class. `Anthropic\Aws\Client`, the client for Claude Platform on AWS, is in beta. It also requires the package `aws/aws-sdk-php` as a soft dependency, so make sure that package is installed in both your staging and production builds.